**I'm new to Claude's Compliance API, so bear with me. If I only care about one particular group, I assume I pass its ID as a query string on the list URL, something like a filter. Is that how it works?**

The documented way to fetch one group is a separate endpoint, Get Compliance Group, and the ID goes in the URL path itself:

```
GET /v1/compliance/groups/{group_id}
```

Here `{group_id}` is a placeholder that you replace with the identifier of the group you want. The call retrieves that single group. It differs from List Compliance Groups, `GET /v1/compliance/groups`, which carries no identifier in its path and lists groups.